**Q: Since Claude Opus 4.5 is only deprecated, can I keep Claude Opus 4.1 or the original Opus 3 around as a backup on the Claude API?**

No, those are retired and no longer available. Claude Opus 4.1 (`claude-opus-4-1-20250805`) was retired on Aug 5, 2026, and Claude Opus 3 (`claude-3-opus-20240229`) on Jan 5, 2026. Claude Opus 4 (`claude-opus-4-20250514`) is gone as well, retired on Jun 15, 2026.

The same dates cover Claude Platform on AWS, Microsoft Foundry and Claude Models on Google Cloud (Anthropic managed). Amazon Bedrock and Claude Models on Google Cloud (Google managed) run on their own schedules. In place of Claude Opus 4.1 or Claude Opus 4, the suggested model is Claude Opus 5.6, `claude-opus-5-6`.